**I heard Anthropic's law clinic plugin can do legal research and hand students citations. Is that what `research-start` does?**

No. The `research-start` skill is part of the legal-clinic plugin ("Claude for Law School Clinics") in Anthropic's GitHub repository anthropics/claude-for-legal, and its output is a research roadmap for a legal issue. That roadmap covers statutes to check, case law areas to investigate, regulatory frameworks and Westlaw search terms. The skill's description calls these "Leads and frameworks, NOT authoritative citations," and it says that students verify and develop everything. A clinic student gets a place to begin, and the work of confirming and building out each lead stays with that student.